Five years in an easily accessible place, the first two of them in an appropriate office of the adviser: that is how long and where records such as advertisements are kept. The count begins at the end of the fiscal year in which the material was last used or disseminated. These figures describe retention under SEC Rule 204-2 (books and records) as summarized, as of July 2026, in the compliance checklist of Anthropic's Claude for Financial Advisors plugin.